Before starting a deep debugging session on a broken Zoom OAuth setup, a quick pass over the usual failure points can find the problem sooner. The partner-built Zoom plugin for Claude provides a checklist for that first pass, meant to catch common OAuth failures fast. It is titled "OAuth 5-Minute Preflight Runbook" and is stored in GitHub's anthropics/knowledge-work-plugins repository under the path `partner-built/zoom-plugin/skills/oauth/RUNBOOK.md`.